**Comparison: permissions that differ between Claude Team and Claude Enterprise**

Both plans use the built-in roles User, Admin, Owner and Primary Owner, and most permissions match. The table gathers several that depend on the plan.

| Permission | Team plan | Enterprise plan |
|---|---|---|
| View usage analytics | Owner, Primary Owner | Admin, Owner, Primary Owner |
| Request audit logs | Not part of the plan | Owner, Primary Owner |
| Manage data retention controls | Not part of the plan | Owner, Primary Owner |
| Custom roles | Not part of the plan | Supported |

Usage analytics is the row where the same role gets different results. An Enterprise Admin can view analytics, and a Team Admin cannot. Users have no access on either plan.

Enterprise analytics permissions also cover smart reports and Smart Reports MCP (beta). Turning them on or off is for Owners and the Primary Owner. After they are on, Admins join those two roles in being able to use them, and Users remain excluded.

Custom roles change how access is assigned on Enterprise. They govern feature access at the group level, and a member whose role is "Custom" has no built-in permissions at all. The custom roles attached to that member's groups determine access entirely, so the role lists in the table don't describe such members.

Two permissions are specific to Team plans, and both concern Claude Duet. Only Owners and the Primary Owner can turn Claude Duet on or off, and only they can delete the organization's Claude Duet data.